Health Connect permissions for Claude for Android are managed apart from the app's other permissions. When Claude requests health access, the Health Connect permissions screen appears and lets the user choose exactly which data types to share. Those choices can be modified at any time in Settings > Apps > Health Connect > App permissions > Claude. Health features are in beta on Pro, Max, and Ultra plans only, require Android 14 or later, and are limited to users in the US.